Mei leads a small developer-tools team. Their Claude Code slash command works properly, and she now wants to know what helps it get found, trusted and kept once it is listed beside other people's work.

The marketplace guidance in the plugin-dev plugin's command-development skill, found in `marketplace-considerations.md` in anthropics/claude-plugins-official, answers with a group called Marketplace Success. It names five principles for slash commands: Discoverable, Professional, Reliable, Maintainable and User-focused.

Mei can review the command against each one. Discoverable concerns its name, description and keywords. Professional concerns presentation and branding. Reliable asks for thorough testing and handled edge cases, while Maintainable asks for versioning, regular updates and support. User-focused covers great UX (user experience) and responsiveness to feedback.